**How to resume work from the support-desk plan**

The file `examples/support-desk/example-run/plan/PLAN.md` in Anthropic's single-agent-loop-kit repository is the plan from a 2026-10-08 audit of a sample support desk for a made-up retailer. It tracks the job of folding subagents, that is, moving their work into one main agent. These steps follow its conventions.

1. **Find the starting point.** A new session picks up at the first unticked status box, then at the first unticked worklist item. In this plan both status boxes are ticked, so work resumes at item 1.

2. **Read the item.** Item 1 is variant `v1`: fold the `returns` subagent into the main agent as a skill plus tools, with the router taking over as the main agent.

3. **Identify the comparison.** Every change is a numbered variant measured against the last one that was kept. For `v1` that is `baseline`, the system as it started. A reverted variant holds on to its number and is skipped. If `v2` were reverted after `v1` was kept, for instance, `v3` would be compared with `v1`.

4. **Note the unfinished parts.** The plan recorded two for item 1: the with/without-skill check had not been run, and the code for the returns subagent had not been deleted.

5. **Check the owners' questions that touch the router.** Its team rules conflict, with orders-first set against shipping-first and returns-first set against mixed requests. The plan asks owners which wins, and adds that most of this disappears once there is no routing.